**Whiteboards and projects compared in the Zoom Whiteboard API**

The Zoom Whiteboard API exposes whiteboards and projects through parallel sets of endpoints. This comparison follows the Whiteboard reference in the Zoom plugin, a partner-built Claude plugin in Anthropic's knowledge-work-plugins repository.

| Task | Whiteboard | Project |
|---|---|---|
| List or create | `GET`, `POST /whiteboards` | `GET`, `POST /whiteboards/projects` |
| Get or delete one | `GET`, `DELETE /whiteboards/{whiteboardId}` | `GET`, `DELETE /whiteboards/projects/{projectId}` |
| Update basic information | `PUT /whiteboards/{whiteboardId}` | `PATCH /whiteboards/projects/{projectId}` |
| List, update or add collaborators | `GET`, `PATCH`, `POST /whiteboards/{whiteboardId}/collaborator` | `GET`, `PATCH`, `POST /whiteboards/projects/{projectId}/collaborators` |
| Remove a collaborator | `DELETE /whiteboards/{whiteboardId}/collaborator/{collaboratorId}` | `DELETE /whiteboards/projects/{projectId}/collaborators/{collaboratorId}` |

Three differences stand out. A whiteboard's basic information is updated with `PUT` (`UpdateAWhiteboardMetadata`), while a project's is updated with `PATCH`. The collaborator path is singular for whiteboards and plural for projects. The sharing calls are also summarized differently: `AddAWhiteboardCollaborator` shares a whiteboard to new users or team chat channels, and the project `POST` shares a project to new users.

Each side also has operations with no counterpart. Whiteboards have `PATCH /whiteboards/{whiteboardId}/share_setting` (`UpdateAWhiteboardShareSetting`), which updates the share setting and is the only operation under the Settings tag. Projects have `GET /whiteboards/projects/{projectId}/subprojects`, which lists subprojects.

The reference groups operations under tags, and the two sides are grouped differently. The five core whiteboard operations (`ListWhiteboards`, `newWhiteboardCreate`, `GetAWhiteboard`, `UpdateAWhiteboardMetadata` and `DeleteAWhiteboard`) form the Document tag, and whiteboard collaborators have a Collaborator tag of their own. Project collaborators sit inside Project, the largest tag, with 12 operations.